**Field values for the Box managed MCP server entry**

The Box entry under **Managed MCP servers** in the Enterprise Admin Console tells Claude Desktop on third-party inference how to reach Box. Its fields are:

| Field | Value |
| - | - |
| **Name** | `Box` |
| **Transport** | **Streamable HTTP** |
| **URL** | `https://mcp.box.com` |
| **OAuth** | **Bring your own client** |
| **Client ID** | The ID generated in the Box Admin Console |
| **Client secret helper script** | Full path of the script that prints the secret |
| **Authorization server** | `["https://api.box.com"]` |

Fleets with both macOS and Windows devices need two entries, `Box-macOS` and `Box-Windows`.